**Where the token goes after a user connects to a remote MCP server**

A token that ends up encrypted on the user's own device, after a browser visit to a service such as Google or Box, is the result of Claude Desktop's OAuth flow for remote managed MCP servers. Each user starts the flow by clicking **Add** or **Connect**. The login happens at the identity provider, which is the OAuth service that the MCP server's vendor operates. This flow applies to remote managed servers that use OAuth.